**Is there a way to look up details about a file Claude made during a chat, through the Compliance API?**

Yes. The Claude Compliance API has an endpoint called "Get Claude-generated file metadata", which you call as `GET /v1/compliance/apps/chats/generated-files/{claude_gen_file_id}`. It covers files that the assistant created via tool use and returns metadata describing the file, such as its display name, MIME type and size. You put the generated file's id in the path in place of `{claude_gen_file_id}`. The response is a JSON object of descriptive fields rather than the file itself.